**Does giving Claude file access make short prompts enough?**

*Since the text editor tool lets Claude view files itself, I've been sending one-liners like "Can you fix my code?" A coworker says that's a weak prompt. Is she right?*

She is. File access through `str_replace_based_edit_tool` doesn't tell Claude where to look or what is wrong. For the models that support the tool, `claude-opus-5-6` among them, clear context helps Claude identify the right files and make appropriate changes. Be specific about which files to examine or which issue to address.

- Less helpful: "Can you fix my code?"
- Better: "There's a syntax error in my primes.py file that prevents it from running. Can you fix it?"

The second prompt names the file (`primes.py`), the kind of problem (a syntax error) and the symptom (it won't run).